**Q: I'm new to the Zoom Video SDK on Linux. I can't find a Canvas API, and I'm not getting any video frames from other people. What am I missing?**

Linux has no Canvas API in the Zoom Video SDK, so video goes through the Raw Data Pipe instead. Frames arrive only after your app subscribes to a user's video pipe, and a missing subscription is the cause that the Zoom plugin's Linux troubleshooting guide (anthropics/knowledge-work-plugins) gives for video frames not being received.

The guide subscribes inside the `onUserVideoStatusChanged` callback. It loops over the user list, gets each user's pipe with `GetVideoPipe()`, and subscribes at 720p with a video delegate:

```cpp
void onUserVideoStatusChanged(..., IVideoSDKVector<IZoomVideoSDKUser*>* userList) override {
    for (int i = 0; i < userList->GetCount(); i++) {
        IZoomVideoSDKUser* user = userList->GetItem(i);
        IZoomVideoSDKRawDataPipe* pipe = user->GetVideoPipe();
        pipe->subscribe(ZoomVideoSDKResolution_720P, videoDelegate);
    }
}
```